Some jobs at a film post-production studio finish in minutes, while others have an agent matching subtitle files to footage for hours. On the long jobs, every request drags along everything that has happened so far.

Automatic compaction on the Claude API suits the long jobs. It works from a threshold, which stops a long agent loop from carrying its entire history forward; the conversation continues from a summary.

Session length decides whether it pays. Anthropic measured it with an issue-triage agent on an earlier model without preserved thinking. Compaction cut the cost of the long run, a variant with 2.6 times the tokens, by 32%, yet saved little or nothing on the 20-issue run. The studio can therefore look for savings on the hours-long jobs and should expect little from the quick ones.